**Briefing: what the Cafeteria connector can read and write**

*Purpose.* The Cafeteria connector appears in the Claude marketplace. It is meant for brand and research teams with a Cafeteria account who want to ask, from Claude, what young consumers think. Its answers rest on brand mentions, demographics and real responses from Cafeteria's research on young consumers, known as Gen Next, and they are confined to the responses that the user's organization has access to.

*Tools.* The connector provides five tools:

- `custom_table_offer`
- `mention_count`
- `query_cafeteria_tables`
- `request_custom_table`
- `top_entities`

*Reading.* The connector's data tools are read-only, meaning that they retrieve data without changing it. This holds for its SQL capability as well. For slices of data that the other tools don't cover, the connector can run ClickHouse SQL, the SQL used by the ClickHouse database, against documented Cafeteria tables. Those queries are read-only, and their results are capped at 1,000 rows.

*Writing.* The connector has a single write action. It notifies the Cafeteria team about a custom table that the user asked for.

*Points to remember.* There are five tools and one write action. SQL runs against the documented Cafeteria tables and returns no more than 1,000 rows. The responses that can be queried are those available to the signed-in user's organization.